**Finding the Slack channels and workspaces a Claude Tag Bundle is attached to**

To learn where a Claude Tag Bundle is attached, an organization can request its Bundle Targets, the entries that each stand for an attachment to a Slack channel or workspace. They come back with the most recent `created_at` first. Ownership limits the answer: channels and workspaces belonging to the organization appear, and any other attachment has no Bundle Target and so is absent. The beta endpoint on the Claude platform that gives this view is List Bundle Targets:

```
GET /v1/organizations/claude_tag/bundles/{bundle_id}/targets
```